**Q: Quick one: can I remove a claude.ai project through an API, and see what was attached to it first?**

Yes to both, through Anthropic's Compliance API. On the read side, it returns chat content, files, and project attachments. On the delete side, it removes chats, files, and projects on demand. So you can look over a project's attachments and then delete the project.

All of these operations require a Compliance Access Key carrying the relevant scope. An Admin API key, the other key type for this API, doesn't qualify for them even though it can query the Activity Feed.

These content endpoints serve Claude Enterprise data only, meaning the chats, files, and projects in claude.ai organizations. A standalone Claude Console organization isn't part of a Claude Enterprise tenant.